# Parent and child organizations in Claude centralized management

Centralized management, in beta on Claude Enterprise plans, gives a company's parent organization an admin console of its own at admin.claude.com. Single sign-on (SSO), directory sync (SCIM), verified domains and groups already applied at the parent level, but admins used to manage them from child organization admin settings. After enrollment they are managed once, for every organization, in the parent console.

## Two levels

The **parent organization** stands for the company and its commercial relationship with Anthropic. Identity providers, domain verification and, where applicable, the Business Associate Agreement (BAA) belong to it.

A **child organization** is one Claude organization beneath the parent. It can be a Claude Enterprise organization, a Team plan, or a Claude Platform organization purchased directly from Anthropic.

Enrollment doesn't merge the children. A hard data boundary still separates them, and each one retains its own users, roles and projects.

## Who controls each level

Two new roles run the parent console. They are assigned on the Admin roles page and are independent of permissions in child organizations.

- A **parent organization owner** can do everything at the parent level, which includes deciding who holds the owner and admin roles. A parent must have at least one owner.
- A **parent organization admin** has the same reach, with one exception: an admin can't choose owners or admins.

A **child organization admin** continues to run everything inside their own organization: users, roles, organization settings, and organization-level security controls such as IP allowlisting and session duration. Parent-level settings, SSO enforcement among them, are neither visible nor editable to a child admin.